Validating a Git marketplace (a container of plugins synchronized from a repository) before connecting it does not require write access in the Claude Enterprise Plugins API. A reviewer's tool might check a candidate marketplace, list a plugin's version history and download a version's archive, all with one scope on its Enterprise Admin API key. That scope is `read:plugins`, which covers marketplace validation together with every `GET` endpoint of the API, archive downloads included.